**Q: Do I have to commit to a single search method for MCP tool discovery?**

No. A hybrid strategy combines approaches behind the `search_tools` meta-tool, which a Model Context Protocol (MCP) host offers so that the model can find tools on demand instead of receiving every definition upfront.

Two example ways to combine them:

- **Score across rankings.** Score tools across both a keyword ranking and an embedding ranking.
- **Choose per situation.** Use different strategies depending on the use case or the query.

The strategies you can draw on are keyword-based matching (BM25, regex), embedding-based retrieval (vector similarity over tool descriptions), and subagent-based selection, where a secondary model picks the tools. Keyword matching suits descriptive names, embeddings handle synonyms better, and subagents usually work very well but can cost more.